The terminal of a podcast producer's show-notes script fills with braces and field names, because the TypeScript code logs every object coming back from its live Claude request. Only the words of the notes should be printed.

Those objects are the events of a Claude API stream. In the TypeScript SDK, reply text travels in events that pass two checks: `event.type` equals `"content_block_delta"`, and `event.delta.type` equals `"text_delta"`. The piece of text itself is in `event.delta.text`.

```typescript
const stream = client.messages.stream({
  model: "claude-opus-5-6",
  max_tokens: 64000,
  messages: [{ role: "user", content: "Write show notes for episode 12" }],
});

for await (const event of stream) {
  if (
    event.type === "content_block_delta" &&
    event.delta.type === "text_delta"
  ) {
    process.stdout.write(event.delta.text);
  }
}
```

The second check matters because `content_block_delta` events also come in other kinds, such as `"thinking_delta"`, whose content sits in a different field.